**Q: My assumption is that if I hook Claude up to Omega Point, Claude is still just estimating my portfolio's risk numbers from general knowledge. Is that how it works?**

No, not according to Omega Point. The Omega Point connector for Claude lets Claude reason directly over your portfolio by running the same risk and performance analytics that power Omega Point's institutional dashboards. The company says the results are "grounded in your live positions and today's market rather than the model's best guess." So the figures come from Omega Point's own analytics applied to what you currently hold, and Claude reasons over that output instead of supplying an estimate of its own.